**Two engineers read a 400 together**

Priya maintains code that runs in a `limited` cloud sandbox (restricted network access) on Claude Managed Agents, which is in beta under the header `managed-agents-2026-04-01`. She brought a failing Messages API request to her colleague Tomas.

**Priya:** It's a 400, and partway through the text it says `cannot be redeemed from a sandbox with restricted network access; retry without it`.

**Tomas:** Then the request tried to redeem a fallback credit from inside the sandbox. You can move the call out of the sandbox, or you can retry without the credit once you get that 400.

**Priya:** Do I have to write the retry?

**Tomas:** If your own code sends the request, yes. Claude Code and the Claude Agent SDK drop the credit and retry on their own.

**Priya:** Would I see this in best-effort mode?

**Tomas:** No. The API doesn't send this 400 in best-effort mode. There, a retry with no appended assistant message is charged the normal price.

**Priya:** My log has a second message too, starting `Requests sent from a sandbox with restricted network access are not allowed to use this endpoint.` It shows up once as a 400 and once as a 403.

**Tomas:** That wording is shared, so the status is what separates them. The 403 came from a request that creates or updates a vault or vault credential. The 400 came from some other call on the list of calls restricted with 400.

**Priya:** Can I fix those with a retry as well?

**Tomas:** Retrying without the credit is specific to the fallback credit error. For both endpoint errors, move the calls out of the sandbox.